**Mounting a public GitHub repository with no token in a Managed Agents session (Java)**

A Java application that mounts an open-source GitHub repository into a Managed Agents session can leave out `authorization_token` when the repository is public. Support for this arrived on 2026-09-10, along with auto mode tool permissions for Managed Agents. Both features were part of Anthropic Java SDK 2.62.0.